**Listing the placeholders in a prompt template**

To generate test values for a template, the code first has to know which placeholders it contains. A regular expression does this by capturing whatever sits between `{{` and `}}`, and converting the matches to a Python set leaves each name only once. Anthropic's synthetic test data notebook (Claude Cookbook, August 16, 2024) packages that logic as `extract_variables`:

```python
import re

def extract_variables(prompt_template):
    return set(re.findall(r"{{([^}]+)}}", prompt_template))

extract_variables("Describe the {{topic}} of a {{animal}}.")
# a set containing 'topic' and 'animal'
```